An accidental history edit, in a Claude API preserved-thinking audit, is an unintended change to content already sent. Typical cases are a timestamp in the system prompt that nobody needed and a plugin landing inline on request 2. On models with preserved thinking, such as Claude Fable 5.2 or Claude Haiku 5.5, the edit invalidates the `thinking` blocks that follow it. The fix is to remove the edit outright, unlike deliberate edits, which get an append-only replacement.